**An admin told me she killed one of our tunnel access tokens yesterday. I'd like to confirm it, ideally by the name she gave it and not just an opaque ID. Is that possible?**

Often, yes. Query `GET /v1/compliance/activities` in the Compliance API and look for `tunnel_token_revoked`, the activity that records an access token for MCP (Model Context Protocol) tunnels being revoked.

The revoked token is identified by `token_id`. The record can also carry `token_name`, the name the administrator gave the token when it was created, if one was given. Because `token_name` is optional and nullable, match on `token_id` when the name isn't there.